**What id do I use to disable a `--plugin-dir` plugin in Claude Code?**

To switch off a session-only plugin that Claude Code receives through `--plugin-dir`, you need its id for the `enabledPlugins` setting. Start from the `name` in the plugin's manifest and append `@inline`. For `hello-plugin`, the result set to `false` looks like this, and it may go in whichever settings file you choose:

```json
"enabledPlugins": {"hello-plugin@inline": false}
```